A backend engineer who maintains an internal tool server has opinions about where the Model Context Protocol (MCP) should go, but she assumes the important work is already fully staffed by insiders and that a newcomer would only be in the way.

The MCP roadmap, as last updated on 2026-11-16, says otherwise. Each priority area on it has a Working Group either behind it or forming around it, and every one of them has room for more contributors. Some groups were still forming during that roadmap period, among them the Agent Identity Working Group and the Core Primitives Working Group. She can pick the area closest to her work, such as Improved Primitives or Improved SDK Developer Experience, and contact the Core Maintainers named for it on Discord. The roadmap describes current thinking, not firm commitments, so priorities may shift.